Leticia Vu has two MCP servers open and is tired of typing the connection name on every line. To make the staging one her default, she has been firing a throwaway `tools/list` at it, which sends a request she doesn't need.

`mcpdo`, the experimental command-line client in `@modelcontextprotocol/inspector`, has a command for exactly this. `connections/use <name>` marks a connection as the most recently used one, and nothing is sent to the server:

```bash
mcpdo connections/use staging
mcpdo tools/list
```

The second command, which names no connection, falls back to `staging`. That fallback applies on an interactive TTY. In a script or agent where stdin is not a TTY, an unnamed command is an error unless `MCP_ALLOW_DEFAULT_CONNECTION=1` is set.